**Claude models open to every Amazon Bedrock customer**

A freelancer ships a meeting-notes template that each client deploys into its own AWS account. He wants the default model to be one that any Amazon Bedrock customer can use. Amazon Bedrock sets access criteria per Claude model, and on Claude in Amazon Bedrock (the `bedrock-mantle` endpoint) six models have open access:

| Model | Model ID |
| --- | --- |
| Claude Fable 5.1 | `anthropic.claude-fable-5-1` |
| Claude Fable 5 | `anthropic.claude-fable-5` |
| Claude Opus 4.8 | `anthropic.claude-opus-4-8` |
| Claude Opus 4.7 | `anthropic.claude-opus-4-7` |
| Claude Sonnet 5 | `anthropic.claude-sonnet-5` |
| Claude Haiku 4.5 | `anthropic.claude-haiku-4-5` |

Any of these IDs suits the template's default. Each client still needs an AWS account with Amazon Bedrock model access enabled for the chosen model. For models outside this list, the criteria are in the AWS console.